**Q: Where does the `k12-lesson-differentiation` skill keep its rules for what goes into the documents, and when are they read?**

They live in `references/output.md`, the output contract of the `k12-lesson-differentiation` skill in Anthropic's k12-teacher-skills repository. That skill adapts an existing lesson into versions for students below, at and above proficiency level. The contract is loaded at Step 5, before any document is made, and this happens on every path. Each rule in it is a hard requirement for the content of the skill's four documents. Appearance is handled elsewhere: the path file, either `rendering/claude-artifact.md` or `rendering/docx.md`, decides how the documents look.